**Q: What checks the rules that Claude generates in the Cookbook content policy pipeline? I went looking in `pipeline.py` for a validator since that's where the compiler is imported from.**

Look in `engine.py`. In the Claude Cookbook guide "Content policy enforcement with Claude", the function is `validate_document`, a static checker that sits in the same Python file as the rule engine. The policy compiler, the stage where Claude turns written policy clauses into JSON rules, uses it in its validator-driven repair loop. The two Claude stages, compiling and extraction, are in `pipeline.py`. The notebook's imports show the split:

```python
from engine import evaluate, validate_document
from pipeline import compile_policies, compile_single_rule, extract_fields
```